**I was under the impression that Claude Opus 4.7 text carries no marking at all. Has that changed?**

That impression is out of date. On November 3, 2026, Anthropic announced that text generated by Claude Mythos 5, Claude Opus 4.7, and Claude Sonnet 4.6 carried its text watermark, which marks AI-generated content. This applied on the platforms listed in the support article "How Claude marks AI-generated content," so check that your platform appears there.

The announcement included one exception, stated for Claude Sonnet 4.6: text generated for a request that set `temperature`, `top_p`, or `top_k` to a non-default value might not carry the watermark. It gave no such caveat for Claude Opus 4.7 or Claude Mythos 5.